**Claude Managed Agents: the default surface for agents**

Claude Managed Agents is the default surface on Claude Platform when the thing being built is an agent. A surface here means the part of the platform that an application is built on, the Messages API being another one. Managed Agents is in beta. Its standing differs by type of project: for an agent it is the starting choice, while for a large repetitive job that is not an agent it is an alternative to the Messages API.